To read the comments on a Zoom clip, an integration sends a GET request to `/clips/{clipId}/comments`; to delete one comment, it sends a DELETE request to `/clips/{clipId}/comments/{commentId}`.

```
GET    /clips/{clipId}/comments
DELETE /clips/{clipId}/comments/{commentId}
```

In the Zoom Clips API, the listing call has the operation ID `Listclipcomments` and the deletion call has the operation ID `Deleteacomment`, as shown in `clips.md` in the partner-built Zoom plugin for Claude.